An airline-catering developer copies settings from a logistics vendor's dashboard for an unattended loading agent: twenty permissions, plus an account labeled "North Depot".

Neither fits the `wag` credential, the workload authorization grant that lets a Claude Managed Agents agent call an MCP server as itself (beta, available by request). The `scope` field, a space-separated list of OAuth scopes to request, holds at most 16 values and 512 characters, and it excludes scopes that Anthropic reserves. The `aud_tenant` field, the account's identifier on the authorization server, holds at most 256 characters of printable ASCII with no spaces.

She trims the list to what the agent needs and asks the vendor for the account's actual identifier, producing an `auth` object like this:

```json
{
  "type": "wag",
  "mcp_server_url": "https://mcp.example.com/mcp",
  "scope": "tickets:read",
  "aud_tenant": "acme-prod"
}
```

Both fields are optional and immutable once the credential exists.